The **Personal connectors** tab, under **Claude's access** in the Claude Tag admin settings, holds the admin controls for members' own connected tools. One control is the list of topics an Owner adds to the sensitive-content check. The other, on the Enterprise plan, sets whether Claude holds every result of a member's connector task for that member's review before posting it. Unlike most Claude Tag settings, these apply to the whole organization and not per channel or workspace.